In `deniedModels`, the Claude Desktop on third-party (3P) list for turning off models (version 20.10192.0 or later), text that is neither a family name like `opus` nor a Claude model ID like `claude-opus-5-5` is matched exactly. A gateway routing alias is an example: the entry turns off only the model that has precisely that ID. As a result, the name that the model picker shows, such as `Opus 5.5`, turns off no Claude model when it is entered in the list.